**Q: My Windows Zoom app can read its own connection quality, but I'd love live updates on everyone else in the meeting too. What's the hook for that?**

Override the `onUserNetworkStatusChanged` callback in a class that implements `IMeetingServiceEvent`. The Meeting SDK for Windows service quality example in the Zoom plugin for Claude, part of Anthropic's `knowledge-work-plugins` repository, uses this callback for real-time quality updates about all users, not just the local one. Methods such as `GetVideoConnQuality` cover only the local user.

```cpp
class MeetingServiceEventListener : public IMeetingServiceEvent {
public:
    void onUserNetworkStatusChanged(
        MeetingComponentType type,
        ConnectionQuality level,
        unsigned int userId,
        bool uplink
    ) override {
        std::cout << "[QUALITY] User " << userId
                  << " quality: " << level << std::endl;
    }

    // ... other IMeetingServiceEvent methods
};
```

The `userId` argument identifies which user each update concerns.